The Claude Science plugin is what gives a user access to Claude Science (beta) inside Claude. According to Anthropic's changelog entry of December 2, 2026, Claude Science is reached in Claude on the web and in the Claude desktop app once the user has added this plugin.